**Q: ngrok is the only tunnel option for testing Zoom webhooks locally, correct?**

No. ngrok is the one marked as recommended in the testing guide of the Zoom plugin for Claude, in Anthropic's knowledge-work-plugins repository, but the guide lists two alternatives for exposing a local webhook server.

The first is Cloudflare Tunnel. You install `cloudflared` with `brew` and pass your local server's base URL to `cloudflared tunnel --url`:

```bash
brew install cloudflare/cloudflare/cloudflared

LOCAL_WEBHOOK_BASE_URL="http://YOUR_DEV_HOST:3000"
cloudflared tunnel --url "$LOCAL_WEBHOOK_BASE_URL"
```

The second is localtunnel, which is installed globally with npm and started with the `lt` command and the local port:

```bash
npm install -g localtunnel
lt --port 3000
```

Both examples assume a server listening on port 3000.